An app on the Claude Messages API may want a different effort level later in a conversation while still reading from its cache. Modifying the top-level setting puts some or all of the cache at risk. There is an alternative that keeps the cache, limited to those models and `thinking` settings that accept it. That alternative is per-message effort.